The Theme examples plugin for Claude Code desktop respects a system request for reduced motion: every scene rests in a composed picture and the bursts of a fireworks show stay hidden, on purpose. Where the app draws without GPU acceleration, the app stops a scene's motion. Whether the app's own Motion setting stops it too depends on the version of the app, and the mod reads no setting of the app.